**Using AWS credentials to list a session's events**

With an AWS access key ID, secret access key and session token, curl can fetch a Claude Managed Agents session's events (beta) on Claude Platform on AWS. The key pair goes in `--user` and the token in `x-amz-security-token`:

```bash
curl https://aws-external-anthropic.$AWS_REGION.api.aws/v1/sessions/$SESSION_ID/events \
    -H 'anthropic-version: 2026-10-21' \
    -H 'anthropic-beta: managed-agents-2026-04-01' \
    --aws-sigv4 "aws:amz:$AWS_REGION:aws-external-anthropic" \
    --user "$AWS_ACCESS_KEY_ID:$AWS_SECRET_ACCESS_KEY" \
    -H "x-amz-security-token: $AWS_SESSION_TOKEN" \
    -H "anthropic-workspace-id: $ANTHROPIC_AWS_WORKSPACE_ID"
```

These credentials take the place of an Anthropic API key. The scheme in this List Events call is AWS SigV4, under the service name `aws-external-anthropic`.